**Claude already modeled our retirement, but now I'm worried about layoffs. Do I need to start over to test that?**

Just describe the scenario in a follow-up prompt in the same conversation. For example: "What if I lose my job at 57 and can only find work at $120K? How does that change the Roth conversion window?"

Claude Opus 5.5 then re-runs the entire analysis. It traces how that single change ripples through income, taxes, withdrawal sequences and the long-term success rate, keeping the interactions between them without simplifying them away. As with the first analysis, the results are based on the documents you provided, so review any change of strategy with a qualified financial professional.